**Q: If the baseline looks clean, Claude can start merging subagents while it waits for my reply, right? I'm using the single agent loop kit.**

No. Step 1: Baseline of the single agent loop kit (GitHub repository anthropics/single-agent-loop-kit) tells Claude not to start changing the system until the person answers the question in the check-in that follows the baseline run. The instruction reads "Do not start changing the system until they answer." It makes no exception for a baseline with no failures or no coverage gaps. After your answer arrives, Claude ticks "Main eval agreed and baseline measured" in the plan's status list. The plan is the file `single-loop/PLAN.md`, where the step also records the evals and baseline numbers.